**Anthropic Java SDK 0.2.0**

Version 0.2.0 of the Anthropic Java SDK was released on 2025-02-12. With it, the client began to send client-side timeout headers, and unnecessary enums were removed from the library. The enum removal was listed among the features and was not marked as a breaking change. Version 0.2.0 followed 0.1.0 (2025-01-31) and preceded 0.3.0 (2025-02-21).